**Should we immediately revoke a key that ended up stored as our MCP tunnel's setup token by accident? My instinct says yes. (Claude Enterprise)**

Identify it first. An API key or token that you stored by mistake stays valid, and the right action depends on what it is:

- **A connect token that an install uses:** Replace the connect token instead of revoking it.
- **Any other API key or token:** Revoking it cuts off its other uses, so check for those, and then have it revoked.

If it's a setup token that belongs to another tunnel, you'll find it on that tunnel's page. On Helm, record which credential the old `tunnel-setup` Secret holds before deleting it. Research preview tunnels follow these instructions only on release 3.0.0 or later.